**Decision guide: who approves Claude's actions in Gmail and Google Drive?**

Claude's Google Workspace connectors can change things as well as read them. The Gmail connector sends, replies to, and forwards email. The Google Drive connector shares, moves, and trashes files, creates folders, uploads any file type (optionally auto-converting it to a Google format), and saves Claude-generated files directly to Drive. That last ability requires code execution and file creation to be enabled. Whether Claude pauses before acting depends on the mode and, on some plans, on the organization.

| Situation | What happens |
|---|---|
| Default, outside Auto mode | Each action Claude takes on your behalf requires your explicit approval. |
| Auto mode | Actions can run without asking, unless an automated check flags them as risky or your organization requires approval. |
| Team or Enterprise plan | Owners decide whether members can allow these actions to run without asking each time. |

**Choose Manual** when you want to approve the actions yourself. Someone asking Claude to trash old Drive files and forward a batch of emails, and who wants to confirm each one first, belongs here.

**Choose Auto mode** when you want connector actions to proceed without a prompt each time and you accept the limits of the safeguard. The automated check can miss risky actions, so an action that ran unflagged was not necessarily low in risk.

**Expect prompts even in Auto mode** in two cases: the check flags the action, or your organization requires approval. A Team or Enterprise member who cannot let actions run unprompted may be seeing a decision made by the organization's owners.